**I came back from leave to an enormous email chain about picking a vendor. Do I need to copy it all into Claude to get the gist?**

Copying isn't necessary if the Microsoft 365 connector is connected and the thread is in your primary Outlook mailbox. Claude can summarize long email threads directly. Try a prompt like "Summarize the email thread about the vendor selection process." Claude reads the thread and gives you a summary with the key points and decisions.

Outlook email is available with either a work or school account or a personal Microsoft account. Messages moved to the separate Online Archive mailbox aren't searched, so those would need to be moved back or pasted into the chat.